Safety Cases become the organization's own review duty when Enterprise Frontier Safeguards (EFS, beta) on Claude Platform on AWS runs with customer-owned storage. Customer-owned storage, a bucket in the customer's cloud account, needs Anthropic Human Review turned off, so reviewers have to come from the organization's staff. The bucket has a planning limit as well: it should be used with one Anthropic organization only.